To judge a command like `rm -rf` or `git reset --hard`, the auto mode classifier in Claude Code can be told whether uncommitted work is at stake, whether staged, modified, or untracked. Setting `status.showUntrackedFiles=no` in the repository doesn't hide untracked files from that report. With server-side classifier review, a first `git reset --hard` may be blocked even though the tree is clean, and the retry can pass once the classifier sees the clean state. Claude Code gathers this information by running `git status` itself.